Each month a tenant administrator collects usage figures from every organization and pastes them into one spreadsheet for the budget office. Claude for Government offers a more direct route. The **Tenant usage keys** setting, on the admin portal's **Config** page, lets tenant administrators create keys that read usage and estimated cost across organizations. It is off by default, so he turns it on before creating a key.

Coverage can have gaps. Saving the setting as off for an organization excludes that organization from what the keys read, unless the tenant has locked the setting on. To keep an organization's off choice for this setting from excluding it, he locks it on at the tenant level. Turning the setting off does not hide an organization's usage from tenant administrators.